Research-synthesis, a skill in Anthropic's Design plugin (repository anthropics/knowledge-work-plugins), focuses on synthesizing user research data into actionable insights. For research methods, interview guides and analysis frameworks, its SKILL.md directs the reader to a separate skill named user-research, in the line "See the **user-research** skill for research methods, interview guides, and analysis frameworks."